A community-run transit map project merges pull requests from volunteers most weeks. One developer plans to point an agent with shell and web access at the repository to tidy up station data.

Before doing so in Claude Managed Agents, the developer should inspect `.claude/skills/`. When a cloud-sandbox session mounts a repository through the `github_repository` resource, the skills in that directory load at session start with no review step. Those skills are agent instructions, which makes them part of the trust boundary. Anyone who can commit to the repository can add or edit them, whether through a merged external PR, a compromised dependency or ordinary contributor access. Session tools such as `bash` and `web_fetch` give any injected instructions real capability.

Two precautions follow. Mount only repositories that are trusted, and audit `.claude/skills/` before mounting one that has external contributors, as this volunteer project does.